Crane maintenance logs at a container port are tidied by an agent whose commands run on a port server. The engineer wrote the program that picks up the jobs, and he is now collecting permissions one at a time, unsure when the list is complete.

That program is an environment worker for a Claude Managed Agents (beta) self-hosted sandbox, and the port uses Claude Models on Google Cloud (Anthropic managed). A worker there proves its identity with Google Cloud credentials. A single grant ends the guesswork: give the worker's Google Cloud identity `roles/claude.user` on the project, because that role contains all the permissions a worker needs.

One precaution comes with it. The worker executes the agent's tool calls locally, so the engineer must store the worker's credentials somewhere those tool calls cannot reach.